A brewery's label-copy generator records nothing about how long its Claude API calls take. Two teammates disagree on the fix: one wants permanent timers inside the request function, and the other doesn't want measurement code running for customers.

Timing code added for a latency investigation has two proper homes. The first is the runner of the project's eval, the program that sends the test tasks through and checks quality. The second applies where the application has no logging of its own, as here: the timing code can go into the application behind a flag, switched on for measurement. Settings that are only being measured, such as a trial effort level, get the same treatment and stay in a test runner or behind a flag. If the team later finds existing logs with per-call timestamps and `usage` objects, those give real numbers without any API charge.